A craft brewery's planning agent stalls for two apparently unrelated reasons. Sometimes it needs tank levels from the brewery's own system, and sometimes it needs the head brewer's go-ahead. The developer expects to build two separate mechanisms.

In Claude Managed Agents (beta), both pauses follow one sequence. The first kind is a custom tool call, which your system runs. The second is a call that needs confirmation under a permission policy.

1. The call arrives as `agent.custom_tool_use`, `agent.tool_use`, or `agent.mcp_tool_use`.
2. You check its `evaluated_permission` (`evaluatedPermission` in Java and PHP, `EvaluatedPermission` in C# and Go). A value of `ask` calls for a `user.tool_confirmation` event. Once a custom tool call is allowed, you run the tool and send `user.custom_tool_result`.
3. The session continues after every blocking call is resolved.

A single handler built around `evaluated_permission` can serve both the tank lookup and the approval.